`max_items` is an optional number argument of the `anthropic_rate_limits` data source, which belongs to the public beta Anthropic Terraform provider and lists an organization's rate-limit entries. It sets the maximum number of items to fetch. Leaving it unset fetches all items, and setting it to 0 has the same effect. This block fetches at most five entries.

```hcl
data "anthropic_rate_limits" "capped" {
  max_items = 5
}
```